`statusCode()`, `headers()` and `parse()` are called on the `HttpResponseFor` object that the Anthropic Java SDK returns when an HTTP method call is prefixed with `withRawResponse()`. The prefix works on any HTTP method call and opens up the status code, the headers and the raw body. In this example, `client` is an `AnthropicClient` and `params` is a `MessageCreateParams`:

```java
HttpResponseFor<Message> message = client.messages().withRawResponse().create(params);

int statusCode = message.statusCode();
Headers headers = message.headers();
Message parsedMessage = message.parse();
```

The last line deserializes the response into the typed `Message`.